A minimum of 3 characters must precede the `*` in a Slack wildcard search; the pattern `wild*` has four and meets that rule. Two related needs have their own syntax. Leaving out messages that contain a given word is written `-word`, and matching a phrase exactly is written with quotation marks, `"exact phrase"`. All three forms appear under text matching in the slack-search skill, part of the Slack plugin in anthropics/knowledge-work-plugins.